A Claude Tag channel managed in Terraform is guarded against destruction without any extra configuration, even when it came in through an import. The guard has a limit: you can still release the channel from Terraform with `terraform state rm` or a `removed` block. This default-on safeguard is the `deletion_protection` argument of `anthropic_beta_claude_tag_slack_channel`, a resource for the beta Claude Tag API offered to Claude Enterprise organizations only.